Suppose you send 50 test requests to a workspace and the log for your AWS KMS key doesn't hold 50 matching entries. With Enterprise Frontier Safeguards (beta) on Claude Platform on AWS, that mismatch is expected. After a customer-managed key takes effect, AWS CloudTrail records `Encrypt` or `Decrypt` calls, though not for each request. Inspect who made the calls instead of how many there are. Those not made by your team should carry a `userIdentity.invokedBy` value matching the service principal your key policy allows, `aws-external-anthropic.amazonaws.com`.